**I'm new to the Zoom Plugin for Claude. How does it suggest structuring a Unity app that uses the Zoom Video SDK?**

The Zoom Plugin is a partner-built Claude plugin in the anthropics/knowledge-work-plugins GitHub repository, made for planning, building and debugging Zoom integrations. It includes a Video SDK Unity reference, and the architecture described there puts a Session Manager Script at the center. The relationship with your scene runs in both directions: the Unity scene and UI call into the Session Manager, and the Session Manager updates the scene in return. The reference's Mermaid flowchart writes those two links like this:

```text
Scene[Unity Scene + UI] --> SessionMgr[Session Manager Script]
SessionMgr --> Scene
```